A real estate listings company runs three self-hosted Claude Managed Agents servers. The operator has finished editing the settings so that agents obtain their own OAuth tokens for a listings MCP server, and he wants a clear sign that the change took hold before telling developers to continue.

The last operator step for workload authorization grants (beta) is to restart the servers and read their logs. Each server must log three things:

- The operator's `mcp.allowed_hostnames` list
- `workload authorization grants are signed`
- `cma-server listening`

He checks all three servers, because the requirement applies to each one. He also compares the logged host list with the one he wrote; the `CMA_MCP__ALLOWED_HOSTNAMES` variable overrides the settings file when set, even if empty. Once the logs match, developers can declare the MCP server on their agents and add a `wag` credential to a vault.